Tom, a technical writer on a Pro plan, attached a well-known service to his Claude account from the terminal and called it `my-notes`. Afterwards he can't find anything named `my-notes` and thinks the setup was lost.

He used `claude mcp add --web` in Claude Code, which adds a remote MCP server to a claude.ai account as a connector. When the address matches a verified listing in the Anthropic Directory (claude.ai/directory, where reviewed connectors are listed), the command tells him to click **Connect** on claude.ai. The connector then carries the listing's name, and the name he typed isn't used. Tom should run `/reload-plugins` or start a new session, then look in `/mcp` for the listing's name.

The command requires a claude.ai login with Claude Code v2.1.330 or later on Pro, Max, or Ultra, and v2.1.332 or later on Team or Enterprise.